Entra ID sign-in in Claude Desktop on 3P with Microsoft Foundry can take place with no browser window at all. The user instead gets the native Microsoft account picker of the operating system and either chooses a work account or signs in to one. Once that dialog closes, Claude Desktop closes its own sign-in page too. Administrators get this broker flow by setting `inferenceFoundryAuthFlow` to `broker`, on devices that satisfy the platform requirements of the OS identity broker.